**A second party that can confirm eligibility**

Without confirmed eligibility for zero data retention, an organization using Claude Opus 5.6 through a cloud provider should keep the model on 30-day retention. Confirmation comes from Anthropic, requested through the account team. On one provider the answer can also come from AWS, and that provider is Amazon Bedrock.